**Q: Where's the "go live" button for a Linked billing app? My test users are happy and I want real customers.**

You don't flip it live directly. You click **Submit for review** on the app's page in the Claude Console, and Anthropic reviews the app before customers can link their organizations to it (organizations with invoiced billing skip the review). Two things stop you at this point. The Console won't publish while any of the app's tabs holds unsaved changes, so save those first. It also won't publish until client authentication is set up. You need the Admin role in your organization. Linked billing belongs to Claude Platform OAuth, a beta service that might not be suitable for production use.